**Q: Netomi talks about a "digital world model." What is that, exactly?**

It is the second of three technologies that Puneet Mehta, Founder and CEO of Netomi, names as the basis of the company's Agentic Digital Experience (ADX) product, which adapts a brand's website to each customer as they browse. Mehta describes the digital world model as a structured graph. It holds the brand's products, content, policies, and actions, along with the relationships between them. Its purpose is context: with the graph in place, every page and interaction is understood in the context of the whole brand. The other two technologies he lists are the stream-based agentic runtime and primed reasoning.